Claude Console organizations assign each member one of five organization roles. The `user` role grants access to the Playground. `claude_code_user` adds Claude Code to Playground access, `developer` adds the management of API keys, and `billing` adds the management of billing. The `admin` role holds every one of those permissions and can also manage users. This list is specific to Console organizations; Claude Enterprise organizations use a different set.